Claude Console's **Compliance API** toggle can be set to off by an organization admin when two conditions hold: the organization is standalone, meaning it has no parent organization, and it doesn't have Enterprise Frontier Safeguards. The consequence is lasting. Activity that goes unrecorded while the Compliance API is off can't be recovered later, so the off period leaves a permanent gap.